**Our GCP admin offered `roles/claude.admin` for my self-hosted Managed Agents worker to save time. Should I take it?**

Ask for `roles/claude.user` on the project instead. On Claude Models on Google Cloud (Anthropic managed), that is the role a self-hosted worker needs. `roles/claude.admin` would function, but it also adds organization-level access.

The worker authenticates with Google Cloud credentials. An environment key generated in the Console is not an option, because those keys don't work on this platform. Note the reach of the smaller role as well: `roles/claude.user` covers every workspace in the project. The worker itself is one you write against the Environments Work endpoints, as the pre-built workers don't support this platform.